**For a small Claude API cost eval, I assumed I need another model to grade the outputs. Is that the standard approach?**

A model-graded judge is the fallback, not the starting point. Pick whichever judging method is cheapest for your workload. If you have known-correct golden answers, diff the outputs against them. If a person can review the results, give them a short rubric to score each output on. If correctness is mechanical, use an automated checker: the tests pass, the JSON validates, or the required fields are present. Using a model as the judge is acceptable when none of those cheaper options exists, but its calls are API spend too, so that cost needs approval like the eval runs themselves.